**Q: What does Claude need before it can redraft a policy with the regulatory-legal plugin, and what happens if I leave something out?**

The policy-redraft skill, part of the regulatory-legal plugin in anthropics/claude-for-legal, tells Claude to begin by loading this file, which holds the policy library index and the practice profile:

```
~/.claude/plugins/config/claude-for-legal/regulatory-legal/CLAUDE.md
```

After that, Claude is to gather three required inputs: the gap to be closed, the current approved policy text, and the text of the rule. All three must be present. When one is missing, the skill's instruction is "ask — don't infer," so Claude is to request it from you instead of filling it in.